A father wants to hand his nine-year-old an iPhone that shows only a few apps he has picked, and his own mother could use the same kind of pared-down phone. He already works with Claude and wonders whether it can help. Tinyphone, a plugin listed in the Claude marketplace, is aimed at this. According to its listing, Tinyphone "keeps only the apps you choose on a kid's or a parent's iPhone," so it covers both the child and the grandmother. Before adding it, he should check his computer, because the listing says "You need Tinyphone for Mac on macOS 27." With that Mac app on that version of macOS in place, he can use the Add to Claude link on the plugin's marketplace page.